The marketing-claims-review skill, in the product-legal plugin of Anthropic's claude-for-legal repository, checks the `## Matter workspaces` section of the practice-level CLAUDE.md. If `Enabled` is `✗`, which is the default for in-house users, the skill uses practice-level context and the matter machinery stays invisible. If workspaces are enabled and no matter is active, Claude is told to ask: "Which matter is this for? Run `/product-legal:matter-workspace switch <slug>` or say `practice-level`."